Suppose a coding agent on the Claude API wants its summaries to list open tasks, and it writes a short summarization prompt for that. This prompt displaces the server's own completely, so it should also request text only and rule out tool calls. A summarization call that ends with `stop_reason` of `tool_use` returns no `compaction` block. The setting involved is custom `instructions` in on-demand compaction (beta `compact-2026-09-04`), where leaving the value blank counts as omitting it.